# Self-test: connector sign-up with Claude

These questions concern an authorization server that lets people sign up with Claude (a Beta Service) while adding a connector. Questions 1 and 2 use this request from Claude:

```text
https://auth.example.com/authorize?response_type=code&client_id=CLAUDE_CLIENT_ID&...&idp_hint=claude
```

1. Does `CLAUDE_CLIENT_ID` match your OAuth app's client ID in the Claude Console?
2. What does `idp_hint=claude` establish about the sender?
3. The person is logged in to your product and the parameter is present. Which condition takes priority?
4. A person finishes your sign-up steps 34 minutes after you saved Claude's request. Do you redirect?
5. A teammate proposes a plain link as the allow button on the permission screen. What should it be?

## Answers

1. No. It is the client ID that your server uses for Claude, and your OAuth app has a separate one.
2. Nothing. Anybody can put it in a URL, so it verifies neither the person nor the OAuth client. That is why the permission screen, the page where a person grants a client access to their account, is always shown: it reveals which client is asking in case it isn't Claude.
3. The login, which is checked first. You can skip to the permission screen, or you can choose to treat the person as logged out.
4. No. Claude's request lasts 30 minutes, and you redirect to its `redirect_uri` only if you saved it less than 30 minutes ago. Recording the save time makes the check possible, and short sign-up steps in the same browser session help people finish in time.
5. A `POST` form covered by cross-site request forgery (CSRF) protection, with a session-bound token. The screen must also refuse framing by other sites.